**Do Claude Code footer badges only work with web links? I'd love one that opens Linear or my editor directly.**

Deep links work too, as long as the scheme is a recognized one. The `footerLinksRegexes` setting in Claude Code builds clickable footer badges from regex matches in turn output, and each badge's URL must use `https`, `http`, or one of these editor or workspace deep-link schemes: `vscode`, `vscode-insiders`, `cursor`, `windsurf`, `zed`, `jetbrains`, `idea`, `slack`, `linear`, `notion`, or `figma`. So `linear` is allowed, and so are editor schemes such as `vscode` and `zed`.

Length is limited as well. Once the placeholders in your `url` template are filled with captured values, a constructed URL longer than 2048 characters is dropped.